**Specific error messages from Skill validation scripts**

A specific error message is the output that lets Claude fix a faulty plan in an Agent Skill. The validation script, which checks Claude's plan file before execution, should be verbose and point to the exact problem:

```
Field 'signature_date' not found. Available fields: customer_name, order_total, signature_date_signed
```

This message does two jobs. It names the field that could not be found, and it lists the fields that do exist.